The default house style of Claude Opus 4.8 is the consistent look it brings to design work, and it appears in slide decks as well as web UIs. Four elements make it up:

- Backgrounds in warm cream or off-white, approximately `#F4F1EA`
- Serif display type such as Georgia, Fraunces, or Playfair
- Italic word-accents
- A terracotta or amber accent color